Saving each large response to a file and opening it in an editor, just to fold away the uninteresting parts, has become a habit for an engineer on a solar-installation quoting tool. The `ant` CLI for Claude Platform includes an interactive explorer for this job. It is a TUI (a text interface inside the terminal) built for folding and searching big responses.

```bash
ant models list --format explore
```

The controls are few. The arrow keys expand and collapse nodes, `/` starts a search, and `q` exits. Passing `--format explore` opens the explorer explicitly, as above. List and retrieve commands also open it by default when they are connected to a terminal, so the engineer will often land in it without the flag.